# Design note: thread and run capacity in a Managed Agents session

A Claude Managed Agents multiagent session (beta) has two separate pools of threads, each with its own limits. A thread is one agent's isolated event stream and conversation history. Suppose the job is to summarize 600 documents.

**Ordinary child threads.** When the coordinator agent delegates to subagents, the session holds at most 25 child threads. A thread that has gone idle keeps its slot until it is archived. Advisor threads, which serve an advisor that the agent consults mid-turn, are exempt. One lasting child thread per document would therefore not fit.

**Workflow run threads.** With dynamic workflows, the agent starts a workflow run, and that run's threads are also exempt from the 25. They are subject to limits that the server sets and that cannot be configured:

- Up to 64 threads work at the same moment in one run today. At that point the run waits for one to finish before it creates another. The API makes no promise about the number 64, so throughput estimates should not depend on it.
- The limit across a run's life is 1,000 threads. Going over the server's limit ends the run with `result.error.type: "thread_limit_error"`, yet the count might still pass 1,000, which makes the figure unsuitable as an exact upper bound.

At one thread per document, 600 documents fit under the lifetime limit but cannot all be worked on simultaneously.

**Several runs.** By default 10 runs can be open in a session at once, idle ones included, while the total over the session's life is unlimited. An eleventh start creates no run: the agent's tool call gets an error, and `workflow_run.error` arrives with `error.type: "max_workflow_runs_error"` and `workflow_run_id: null`.

**Labels.** Names of runs and phases are cut to 64 characters and descriptions to 256, so distinguishing words belong at the front.